# Handoff letter: what the conversation store must accept

You're inheriting the service that saves Claude API responses and replays them as history, so here is what I learned about thinking blocks that look broken but aren't.

An empty `thinking` field is valid data. We request `display: "summarized"` on Claude Sonnet 5.6, where, as on Claude Opus 5.6, a block's summary is produced for us only after that block's reasoning finishes. No request setting moves it earlier. When a refusal, an error, or a limit such as `max_tokens` stops the reasoning partway, the summary never comes. Our batch-style jobs that don't stream see the same gap as the streaming ones.

Please don't tie the empty case to failures, though. A response that ends normally can also lack a summary, which is why the schema allows an empty string for every thinking block. What matters for replay is the `signature`, the field that holds the full thinking in encrypted form. A block with a signature and no summary goes back to the API in the usual way, unchanged, inside the assistant message.

The second oddity involves `redacted_thinking` blocks, which carry encrypted data and have no text field. Our streaming path assembles blocks by hand and sends the `thinking-token-count-2026-05-13` beta header, which adds token estimates to `thinking_delta` events. Those estimate events can show up inside a redacted block. Code that appends each delta's text to the current block will find nothing to append to, so our assembler records the estimate and leaves the redacted block as it arrived. Redacted blocks get stored and sent back like any thinking block.